pptx-author and xlsx-author are two file-producing skills in the financial-analysis plugin of Anthropic's Claude for Financial Services. pptx-author produces a `.pptx` file headlessly, and xlsx-author does the same for a `.xlsx` file. Both are marked for Managed Agent mode, meaning deployment through the Claude Managed Agents API behind a firm's own workflow engine. Neither skill has a slash command.